Aiko is piloting the Claude for Office add-in at a publishing house and approved it for documents labeled General or Public. The next morning an editor reports that the add-in won't run on a new draft that has no label yet.

That is how an allowlist in `access_policies` behaves. The first `allow` written for an (action, resource type) pair flips that scope to default-deny: only files matching an `allow` statement's identifiers pass, and unlabeled files no longer pass either. Aiko's statement matches Microsoft Purview sensitivity labels by GUID:

```json
{
  "effect": "allow",
  "action": "addin.access",
  "resource": {
    "type": "open_file",
    "identifiers": [
      { "type": "mip_label_guid", "equals": "<general-guid>" },
      { "type": "mip_label_guid", "equals": "<public-guid>" }
    ]
  }
}
```

The claude-for-msft-365-install plugin's access-policies command adds one more rule: a matching `deny` still wins over a matching `allow`.